On a fresh machine, a developer is writing the setup steps for a personal finance spreadsheet helper in Python. The program launches a local Model Context Protocol (MCP) server and needs to hand that server's tools to Claude, and the developer wants to know what to install and which interpreter to require.

The conversion functions for this job are the Anthropic SDK's client-side MCP helpers, which translate MCP types into Claude API types for apps that manage their own MCP connection. In Python they come with an optional extra named `mcp`:

```bash
pip install "anthropic[mcp]"
```

The extra needs Python 3.10 or later, so the setup notes should state that minimum, and a machine on an older interpreter has to be upgraded first. Once installed, the helpers are imported from `anthropic.lib.tools.mcp`.